**When the server stops a turn midway**

Amara builds a travel-planning assistant. On complicated itineraries the reply sometimes arrives unfinished, and her workaround is to append a user message saying "please keep going."

The beta Claude Messages API (POST `/v1/messages`) has a defined way to handle this. When the response's `stop_details` has `type: "pause_turn"`, the server paused the turn. Amara continues it by sending the request again with the response's content placed at the end of `messages` in an `assistant` message.

That follow-up request has one more requirement: it either sends the resumption token or disables `resumption`. The token is an opaque value found in `stop_details.resumption` when its `type` is `"available"`, and it is passed back like this:

```json
"resumption": {"type": "enabled", "token": "..."}
```

If `stop_details.resumption` has `type: "unavailable"`, the pause came with no token to send.